A support engineer at a bike-rental company has just created a Claude API key. Before writing any application code for an FAQ assistant, he wants to send one request using plain cURL.

He sends a `POST` request to the Messages API at `https://api.anthropic.com/v1/messages`. It carries three headers: `content-type`, `x-api-key` with his key, and `anthropic-version`. The key comes from the `ANTHROPIC_API_KEY` environment variable, which he has exported in his shell.

```bash
curl https://api.anthropic.com/v1/messages \
  -H "content-type: application/json" \
  -H "x-api-key: $ANTHROPIC_API_KEY" \
  -H "anthropic-version: 2026-10-21" \
  -d '{
    "model": "claude-opus-5-6",
    "max_tokens": 1000,
    "messages": [
      {"role": "user", "content": "How do I fix a slipping bike chain?"}
    ]
  }'
```

The JSON body names the model, `claude-opus-5-6`, sets `max_tokens` to 1000, and lists the messages, here a single one with the role `user`. The response is JSON containing the assistant's message.